`container.id` identifies the sandboxed container used by Claude API code execution, including the web tools' dynamic filtering. In a manual loop, once any response has a `container`, send the last ID you received as `container` on every later request. Omit it and a turn resumed after `pause_turn` runs in a new container, and files written before the pause are gone. In Python, with `container_id` holding the last `container.id`:

```python
response = client.messages.create(
    model="claude-opus-5-6", max_tokens=16000,
    messages=messages, tools=tools, container=container_id,
)
```